Always allow is the setting that lets Claude use a tool without asking each time. On or after December 9, 2026, users on Team and Enterprise plans can choose it for any of the Microsoft 365 connector's Teams messaging tools (sending a chat message, posting or replying in a channel) that their admin sets to Always allow. This exception to per-message confirmation doesn't apply in organizations that have enabled HIPAA.